# Reading a task entry in the Claude Cookbook tool evaluation report

The Claude Cookbook recipe "Tool evaluation" (published September 10, 2025) has agents independently run tasks from an evaluation file using the tools under test. Its Python agent loop uses the Anthropic SDK with `model = "claude-sonnet-4-6"`. The resulting evaluation report contains one entry per task.

An entry opens with six fields: the Prompt, the Ground Truth Response (the expected answer), the Actual Response, a Correct mark, the Duration in seconds, and Tool Calls. Two sections written by the agent follow. Summary describes the steps it took, and Feedback critiques the tools it was given.

Tool Calls is JSON. Each key is a tool name, and its value holds the number of calls and a list with one duration per call:

```json
{"calculator": {"count": 1, "durations": [8.845329284667969e-05]}}
```

The recipe's sample report tested an example calculator tool. Three of its tasks were all marked correct but needed different amounts of effort:

| Task | Answer | Calculator calls | Duration |
|---|---|---|---|
| Photon energy | `3.61e-19` | 1 | 8.61s |
| Quadratic root | `2` | 4 | 16.37s |
| Mortgage payment | `1013.37` | 6 | 19.65s |

For the photon task, the calculator accepted the first expression it received. The quadratic task ran into syntax errors before an expression worked. The mortgage task matched its ground truth, yet the agent had hit errors on the `^` operator and on rounding functions along the way. The Correct mark reveals none of that friction. The call count and duration hint at it, and the Summary and Feedback sections name the specific failures.